Two people share the work at an outdoor clothing retailer. Amara studies the numbers and wants to rank products and compare channels. Felix handles the stores and needs to correct stock counts and fulfill orders. They ask whether one Claude plugin serves both jobs.

The Windsor.ai for E-commerce plugin splits them between two skills. Amara's is `ecommerce-insights`, which reports, ranks, compares and trends performance across Shopify, Amazon Seller Central, WooCommerce, BigCommerce, Klaviyo and Google Merchant Center. Felix's is `ecommerce-manage`, which makes confirmed changes on Shopify, Amazon Seller Central, WooCommerce, Klaviyo and Google Merchant Center, such as updating Shopify products and inventory and fulfilling orders.

The two platform lists differ by one name. BigCommerce appears in the description of `ecommerce-insights` but not in that of `ecommerce-manage`, which matters if the retailer expects to make changes there.